Growth that comes from a superior product, business acumen or historic accident is set apart from willfully acquiring or maintaining monopoly power, and only the willful kind satisfies the second element in one antitrust template from Anthropic's claude-for-legal repository. The other three elements are monopoly power in the relevant market, antitrust injury and damages. Together they form the four-element baseline, subject to the controlling pattern instruction or statute, that the claim-chart skill gives for monopolization under Sherman Act § 2.